**I'm halfway through a long chat in the Claude app and want a different model. Do I have to start a new conversation?**

No, you can stay in the same chat. The model menu next to the send button controls three settings: which Claude model you're chatting with, how much effort it puts into each response, and whether it uses thinking, meaning working through its reasoning before it answers. You can change the model, the effort level or the thinking setting at any point in a conversation. The new setting applies starting with Claude's next response, so make the change and then send your next message.